**Saving my agent returns a 400 saying the MCP server URL host is not allowed. Self-hosted Claude Managed Agents. Cause?**

The host in your Model Context Protocol (MCP) server URL isn't on your server's allowlist. Self-hosted Claude Managed Agents rejects such a save with a `400` error and this message, where `{host}` stands for the rejected host:

```
MCP server URL host "{host}" is not allowed
```

The allowlist starts empty, so an MCP host has to be added before the agent is saved. Put the exact hostname in `mcp.allowed_hostnames` in the settings file, apply the change, and save the agent again. If you believe the host is already listed, check whether you listed only a parent domain, because an entry doesn't cover subdomains.